At the end of the first-login code for a study flashcard app, the developer has a validated token and a chosen account, and asks what is left to write. A teammate suggests a shortcut: attach the Claude identity to whichever account the browser currently has open.

Two actions finish a first-time sign-in with Sign in with Claude, a Beta Service whose behavior can change. The back end stores the ID token's `sub` claim, the identifier that stays the same for a person within one OAuth app, on the account. Then it starts the app's own session for the user. On later sign-ins, the stored `sub` finds that account.

The account is either newly created or an existing one matched by email address under the `email_verified` rules. The shortcut is ruled out: a `sub` must not be stored on an account only because the browser is logged in to it.